Output that an engineer can trust and review is the stated reason why one Claude for Manufacturing skill refuses to create parts from nothing. The alternative, in the skill's words, would be "a pile of new geometry nobody asked for." To avoid that, design-space-explore always starts from the engineer's existing CAD model and limits itself to producing variants of that model in Autodesk Fusion.